Anthropic's courses are found at https://academy.claude.com/courses. Their subject is building with Claude, and their format is the step-by-step lesson. The address is on the academy.claude.com domain, which differs from platform.claude.com, where the Claude Cookbook, the use case guides and the glossary are located. Courses is one of the learning resources that Claude Platform lists for developers.